**I pointed my self-hosted worker at a different folder. Where do the agent's skills end up, and does Claude need to be told?**

A self-hosted worker for Claude Managed Agents (beta) downloads each of the agent's skills to `<workdir>/skills/<name>/`. Here `<workdir>` is the worker's working directory and `<name>` is the skill's name. With a working directory of `/srv/agent`, for instance, the skills sit under `/srv/agent/skills/`.

And yes, tell the agent. Anthropic's cloud sandboxes keep skills in `/workspace`, so whenever your working directory is anything else, update the agent's system prompt so that Claude can locate the skill files. This includes the case where you set nothing at all, because the worker then uses the current directory.